**I gave Claude Tag a big job a few minutes ago. One message came back, then zero notifications. Has it frozen?**

Probably not. On a longer task, Claude Tag's first reply in the Slack thread is a checklist, a live task list that Claude edits in place as it works. Slack doesn't notify anyone when a message is edited, so the thread can look frozen from the outside while the list keeps moving. A quiet thread usually means that Claude is in the middle of the task. Open the thread and look at the checklist: items checked off since your last visit show that the work is progressing.